Calling `client.messages.create()` with `stream=True` gives the low-level form of streaming in the Anthropic Python SDK. The call returns a raw iterator over the Claude API's streaming events, and a plain `for` loop can read each one, for example to print its `type`. The SDK accumulates no final message for the caller in this form.

```python
for event in client.messages.create(
    model="claude-opus-5-6",
    max_tokens=64000,
    messages=[{"role": "user", "content": "Write a story"}],
    stream=True,
):
    print(event.type)
```